After a contractor finishes his engagement, an operations engineer named Wei wants to replace the credentials in the team's Stytch Project. He asks which of them an AI assistant can create, view and remove.

The Stytch MCP Server, offered through the Stytch plugin in the Claude marketplace, handles two kinds: public tokens and secrets. Public tokens have three tools, and secrets have two:

```
createPublicToken
getAllPublicTokens
deletePublicToken

createSecret
deleteSecret
```

Wei can have the assistant retrieve the public tokens with `getAllPublicTokens`, add a new one with `createPublicToken`, and remove an old one with `deletePublicToken`. For secrets, the assistant can make a new one with `createSecret` and remove one with `deleteSecret`. The two sets differ: the Stytch listing shows a tool that gets all public tokens, and it shows only create and delete tools for secrets.